National and state regulators publish and update their lists of assessment triggers regularly, which is why Anthropic's claude-for-legal privacy-legal plugin tells Claude not to rely on a static checklist. The use-case-triage skill instead calls for research into the mandatory privacy/data-protection assessment triggers now in force, with effective dates and pinpoint citations to the controlling statute, regulation or regulator guidance. Anything uncertain goes to an attorney for verification and is not guessed. The research covers each regime that the practice `CLAUDE.md` lists under `## Regulatory footprint`.